**Results endpoint support in the Java client**

Support for the results endpoint reached Anthropic's Java client on January 22, 2025, while the library was still publishing alpha versions. More robust message roundtripping was the only other feature in that release, and no breaking change was listed for it. The version of the Anthropic Java SDK (anthropic-sdk-java) that delivered both was 0.1.0-alpha.9.